**Just checking before I copy it: for chat in Zoom RTMS, the Zoom plugin's example config sets nothing but a content type, the same one transcripts use?**

That's correct. The `chat` block is the smallest of the five blocks in `mediaParams`, the complete RTMS media configuration shown in the partner-built Zoom plugin in Anthropic's knowledge-work-plugins repository. It has a single field:

```javascript
chat: {
  content_type: 5   // TEXT
}
```

The value 5 is the text content type, `MEDIA_CONTENT_TYPE_TEXT`, and the `transcript` block uses that same `content_type: 5`. Where the two differ is in extra fields: the transcript block also carries `src_language: 9` for English and `enable_lid: false` to turn off Language Identification, whereas the chat block in the example has no other settings.